A group id copied from the spend-limits API or from a response arrives in tagged form, beginning with `rbac_group_`, and can be used as it is to scope organization activity summaries to that RBAC (role-based access control) group. A bare group UUID works as well. Both are valid values for the `rbac_group_id` filter, sent as `filter[]=rbac_group_id:{id}` to the Claude API's beta Get Activity Summaries endpoint, `GET /v1/organizations/analytics/summaries`, which serves Claude Enterprise organizations using the `read:analytics` scope.